**If the new tunnel certificate causes trouble, I can `helm rollback`, can't I?**

That won't undo it. On a Claude Enterprise MCP tunnel with a certificate authority (CA) and key that you supplied, the Helm step that issues a server certificate from the new CA (the upgrade with `setup.force=true`) puts that certificate in service. A `helm rollback` leaves it in service.

Returning to the old CA has its own path, which is open while that CA is active and has more than 90 days remaining. You set `certificates.caSecret` back to the old Secret's name, run setup again, and repeat the certificate check and restart using the old `ca.crt`, all before anyone revokes the new CA.